Ravi, a backend developer, can install packages from `registry.example.com` in his own Claude Code cloud sessions. When he switches to the environment his whole team uses, the same host is unreachable. His organization has the unified HIPAA configuration applied, and an Owner had already allowed that host for personal environments at **Organization settings > Capabilities**.

A cloud environment is the configuration a Claude Code cloud session runs in, including its network access. With the unified HIPAA configuration applied, sessions in a shared environment don't get the domains allowed for personal environments such as **Default**. An Owner has to allow the domain in the shared environment itself. Ravi should send an Owner the domain and the name of the shared environment. The Owner edits that environment on the **Cloud environments** page in admin settings and saves it, and Ravi then starts a new session there.